**Numbered steps or a checklist: when does an Agent Skill call for each?**

They apply at different levels of complexity. Any complex operation should be written as a workflow, meaning a series of clear, sequential steps. Spelling out the steps prevents Claude from skipping critical validation, such as a check that has to pass before the next action.

For particularly complex workflows, add a checklist as well and tell Claude to copy it into its response and check items off as it goes. Anthropic's PDF form example introduces its list with "Copy this checklist and check off items as you complete them:" and writes entries like `- [ ] Step 3: Validate mapping (run validate_fields.py)`. That visible list lets both you and Claude track progress through the multistep job.